An engineering manager has a repository full of pull requests, a ticket tracker and a design document for a billing rewrite, and he needs one page that pulls them together before a planning meeting. He has the project-artifact plugin from Anthropic's claude-plugins-official repository installed in Claude Code but has never used it.

Getting started takes one command:

```
/project-artifact
```

He can also skip the command and simply ask for a status page for his project. Either way, he then points the plugin at the project's sources, which can include the repo and its PRs, a tracker, or a design doc. The plugin builds the page from those sources, publishes it, and tells him the URL where it lives.